**`client.beta.sessions.create` stores a path and mounts nothing (Python)**

`client.beta.sessions.create` is the Python SDK call that starts a Claude Managed Agents (beta) session for an agent in an environment. Given a `metadata` argument, it lets the session carry a file reference:

```python
session = client.beta.sessions.create(
    agent=agent.id,
    environment_id=environment.id,
    metadata={"input_file": "s3://my-bucket/data.csv"},
)
```

Here the reference is the S3 path stored under `input_file`. The call doesn't put `data.csv` into a self-hosted sandbox, because Anthropic doesn't mount files there. The developer's launch code, such as a spawn script or `--on-work` handler, still has to stage it.